**Error code reference: `too_many_listed_tag_values` (`400`)**

Seeing `too_many_listed_tag_values` means that a tag key's list has reached its limit on active values. The Claude Admin API returns it in `error.details.error_code` for project tags, a feature in beta. Because the limit counts active values, archiving some of them makes room, and an owner can do that in claude.ai.